**Briefing: the two parts of the Lumnia plugin**

**What it is.** Lumnia is listed among the plugins in the Claude marketplace, at claude.com/marketplace/plugins/lumnia. According to that listing, it lets a user write legal requests, narrow law firms down to a shortlist and compare their proposals, all in Claude.

**What it contains.** The plugin has two components.

| Component | What the listing says about it |
|---|---|
| Lumnia (connector) | Connects to mcp.lumnia.com |
| lumnia-requests | For use when a user wants outside legal help or asks about their Lumnia requests |

**How the two descriptions differ.** The connector is described by its destination, the address mcp.lumnia.com. The lumnia-requests component is described by the occasions on which it should be used. Its description opens: "Use when the user wants outside legal help or asks about their Lumnia requests (RFPs)". An RFP is a request for proposals, here one addressed to law firms.

**Tasks covered by lumnia-requests.** The tasks named for this component include the following:

- drafting a request for law firms
- answering Lumnia's questions
- reviewing the request and editing it
- approving the request

A user who tells Claude that they need a law firm falls within its stated purpose, and so does a user who asks about a Lumnia request they already have.